Lucía's company sells one app to individual shoppers and another to business customers, and both use Stytch. She needs to check and change the developer kit settings for each and wants to avoid mixing them up.

The Stytch MCP Server keeps Consumer and B2B (business-to-business) SDK configuration in separate tools, where SDK means software development kit. The server comes with the Stytch plugin in the Claude marketplace and enables AI assistants to programmatically manage a Stytch Project.

```
getConsumerSDKConfig
updateConsumerSDKConfig

getB2BSDKConfig
updateB2BSDKConfig
```

For the Consumer side, `getConsumerSDKConfig` reads the configuration and `updateConsumerSDKConfig` changes it. For the B2B side, `getB2BSDKConfig` reads it and `updateB2BSDKConfig` changes it. Lucía picks the pair by the word in the tool name, `Consumer` or `B2B`, and then picks get or update according to the job.